**An old latency tweak turns into a 400**

Months ago, the developer of an email subject-line suggester added one setting so that Claude Sonnet 5.5 would skip its reasoning step:

```text
thinking: {"type": "between_tools"}
```

Today he pointed the service at `claude-sonnet-5-6`, and the logs filled with 400 errors whose message begins:

```text
"thinking.type.between_tools" is not supported for this model.
```

That setting is how thinking is turned off on Claude Sonnet 5.5. Claude Sonnet 5.6 has no equivalent: it runs every request with adaptive thinking, and thinking can't be disabled. Retrying or hunting for another off value won't help.

The fix is to drop the setting and accept adaptive thinking, either by leaving the `thinking` field out or by sending `thinking: {"type": "adaptive"}`. Code that used to run with thinking off should move to adaptive thinking at `low` effort.